While wiring up a code review bot, a developer looks for a spot in the agent definition to paste the token for GitHub's tool server and cannot see where it belongs.

In Claude Managed Agents (beta), that token goes in a vault, a store of credentials for MCP servers, which are external servers that supply tools. The agent declares the server in `mcp_servers` with no auth. Each session then attaches the vaults holding credentials for those server URLs through `vault_ids`. In the Ruby SDK, with an existing `environment` and `vault`:

```ruby
agent = client.beta.agents.create(
  name: "GitHub Assistant",
  model: :"claude-opus-5-6",
  mcp_servers: [
    {type: "url", name: "github", url: "https://api.githubcopilot.com/mcp/"}
  ],
  tools: [{type: "mcp_toolset", mcp_server_name: "github"}]
)

session = client.beta.sessions.create(
  agent: {type: "agent", id: agent.id, version: agent.version},
  environment_id: environment.id,
  async_tools: {type: "enabled"},
  vault_ids: [vault.id]
)
```

The agent is created once during setup, and the credentials are chosen when each session starts.